A plant nursery's chat command should reply with the company's throughput figures for Claude Opus 5.6. Since only one model is requested, the developer wrote `rate_limits.limits` as if a single record came back.

In the Python SDK, the Rate Limits API's filtered call is still a list call. The `model` argument narrows the results to the entry containing that model, and the result is read with the same loop as the unfiltered list:

```python
import anthropic

client = anthropic.Anthropic()
rate_limits = client.organization.rate_limits.list(model="claude-opus-5-6")

for entry in rate_limits:
    print(entry.group.type, entry.models)
    for limit in entry.limits:
        print(f"  {limit.type}: {limit.value}")
```

`entry.group.type` gives the kind of rate limit group, `entry.models` names the models that share its limits, and each item in `entry.limits` has a `type`, such as `requests_per_minute`, and a `value`. The default client reads the Admin API key from `ANTHROPIC_API_KEY`.